**Q: Minimal scaffolding for a TypeScript CLI that answers Claude's questions through the Claude Agent SDK? Imports, stdin, printing the result.**

Import `query` and the `PermissionResult` type from `@anthropic-ai/claude-agent-sdk`, read the terminal with `readline/promises`, and print the final output from inside the message loop:

```typescript
import { query } from "@anthropic-ai/claude-agent-sdk";
import type { PermissionResult } from "@anthropic-ai/claude-agent-sdk";
import * as readline from "readline/promises";

async function prompt(question: string): Promise<string> {
  const rl = readline.createInterface({ input: process.stdin, output: process.stdout });
  const answer = await rl.question(question);
  rl.close();
  return answer;
}

async function main() {
  for await (const message of query({
    prompt: "Help me decide on the tech stack for a new mobile app",
    options: { canUseTool }
  })) {
    if ("result" in message) console.log(message.result);
  }
}

main();
```

Here `canUseTool` stands for the callback you define. It sends `AskUserQuestion` calls, which carry Claude's clarifying questions, to a handler that calls `prompt` and returns a `Promise<PermissionResult>`. Run the file with `npx tsx`.